`whatsapp-click-to-whatsapp-ads` is one of the skills included in WhatsApp Business Skills, the Automations.app plugin in the Claude marketplace. It both plans and audits Click-to-WhatsApp ads. Its scope, as the listing describes it, also takes in ad copy, conversation starters, and attribution that runs from spend to qualified chats.